**Match or no match: a drill on vault credential URLs**

Claude Managed Agents (beta) stores MCP credentials in vaults. The `vault_ids` passed at session creation apply to every thread in a multiagent session, while MCP servers are declared per agent definition. The link between the two is a URL comparison: the credential's `mcp_server_url` against the agent's `mcp_servers[].url`.

Take a researcher subagent that alone declares GitHub (Python SDK):

```python
research_agent = client.beta.agents.create(
    name="researcher",
    model="claude-haiku-5-5",
    mcp_servers=[
        {"type": "url", "name": "github", "url": "https://api.githubcopilot.com/mcp/"},
    ],
    tools=[{"type": "mcp_toolset", "mcp_server_name": "github"}],
)
```

The lead agent, meaning the agent that the session runs, does not declare this server and so cannot use it. The researcher's thread gets the GitHub credential from the session's vault, provided the URLs match. Before comparing, the platform lowercases scheme and host and strips default ports and trailing slashes from both URLs. Decide each case before reading the verdict.

| Credential's `mcp_server_url` | Verdict | Reason |
| --- | --- | --- |
| `https://api.githubcopilot.com/mcp` | Match | Trailing slash is stripped |
| `https://API.GitHubCopilot.com/mcp/` | Match | Host is lowercased |
| `https://api.githubcopilot.com:443/mcp/` | Match | Default port is stripped |
| `https://api.githubcopilot.com:8443/mcp/` | No match | Non-default port |
| `https://githubcopilot.com/mcp/` | No match | Different subdomain |
| `https://api.githubcopilot.com/` | No match | Different path |

The table doubles as a debugging aid. When an agent has declared a server and its calls still fail to authenticate, compare the two URLs and look for differences like those in the last three rows. Differences like those in the first three rows are never the cause. If several agents use different servers, repeat the comparison for each one, because the session needs a credential for every MCP server that any of its agents uses.